**Metrics Local MCP Server from the Commerce Layer Metrics plugin**

The Metrics Local MCP Server, offered in the Claude marketplace as Commerce Layer Metrics, exposes a set of tools for interacting with the Commerce Layer Metrics API. Its listing claims that the server enables users to extract "almost any kind of data information" from the history of their organization's orders, returns or carts. The API that the tools call has its documentation at docs.commercelayer.io/metrics.